A marketing analyst has a plugin enabled on his claude.ai account that formats campaign reports the way his team likes. He set up a weekly scheduled task to run in Anthropic's cloud, but the runs ignored the plugin, so he pasted its formatting rules into the task prompt as a substitute.

An improvement in Claude Code 2.1.314 (October 30, 2026) makes the pasted rules unnecessary. For cloud sessions, the release improved scheduled tasks so that runs in Anthropic's cloud load the plugins enabled on the user's claude.ai account.

He confirms that the plugin is enabled on the claude.ai account that owns the task, then trims the copied rules out of the prompt. The improvement was reported for runs in Anthropic's cloud, and it concerns the plugins enabled on the account, so that enabled list is what he checks when a run lacks a plugin.